**Steps to fix a signature-checking webhook receiver after the Claude Security move?**

Non-Slack webhooks on a project moved to the new Claude Security experience (beta, Claude Enterprise plans) have a new signing secret and Standard Webhooks signatures. To update your receiver:

1. Open Webhooks and click "Rotate signing secret."
2. Copy the secret right away, because it's shown only once.
3. Add the secret to your receiver with a Standard Webhooks check.
4. Turn the webhook on if it's off, then click "Send test event."

Until this is done, a receiver that checks signatures refuses messages, and they're dropped after a few retries. Slack webhooks don't need these steps.